**Q: A tutorial told me to paste my key as a string into `Anthropic(api_key=...)`. Is that how the Python client is meant to be used?**

The `api_key` argument is real, but a literal key in a source file ends up in source control, where keys don't belong. The Claude Python SDK gives you two ways to supply a Developer API key without writing it into code:

```python
client = Anthropic()  # reads ANTHROPIC_API_KEY
```

```python
client = Anthropic(api_key=key_from_your_secrets_manager)
```

With the first, you set the `ANTHROPIC_API_KEY` environment variable and the client picks it up. With the second, your program loads the key from a secrets manager and passes the resulting variable. Besides source control, keep the key out of client-side code and out of prompts.